**Q: Minimum versions for the Managed Agents reference custom tool loop in Python?**

You need Python 3.11 or later and the `anthropic` package at 2.19.0 or later. The reference custom tool loop is the async client loop for Claude Managed Agents (beta sessions API) that can reconnect, restart and retry failed sends.

The SDK minimum has a specific reason: 2.19.0 is the first release of the `anthropic` Python SDK with permission policies on custom tools. An earlier release doesn't have them. Check both the interpreter and the installed package before adopting the loop, and upgrade the package if it's older:

```bash
pip install "anthropic>=2.19.0"
```